Is a no-thinking answer from Claude a beta capability on some clouds? It is not on any of these: Amazon Bedrock, Amazon Bedrock (bedrock-runtime), Claude Platform on AWS, Claude Models on Google Cloud (Google managed), Claude Models on Google Cloud (Anthropic managed), Microsoft Foundry and the Claude API all list it as stable. As for zero data retention (ZDR), it is eligible, with the caveat that Covered Models face restrictions. The feature in question is turning off thinking, available on models that allow it.